A knitting-pattern helper shows two bugs after moving to Claude Opus 5.6. Its display code assumes the opening piece of every reply is readable text, and it rewrites old messages whenever a knitter changes yarn weight mid-chat.

Thinking blocks explain both. Adaptive thinking is always on for Claude Opus 5.6, so a response can begin with `thinking` blocks ahead of the answer. Read the content by block type, as in this Python loop:

```python
for block in response.content:
    if block.type == "text":
        print(block.text)
```

The second bug concerns what goes back to the Messages API. When a request to Claude Opus 5.6 includes thinking blocks from previous replies, the earlier turns have to stay unchanged, or the request can return a 400 error. The helper should stop editing its history and leave past turns exactly as they were.